Some security teams want each AI agent to have its own identity, to reach tools and skills through permissions, and to leave a full audit trail. Among the platforms that integrate with the Claude Compliance API, the one that provides this combination is Willow. The Compliance API is offered on Claude Enterprise plans and to Claude Platform customers, and Willow has a setup guide for connecting to it.